**Q: Upgrading from Claude Sonnet 5.5 to Claude Sonnet 5.6 this sprint. Same family, so my `between_tools` thinking setting should carry over untouched, right?**

It won't. Claude Sonnet 5.5 is the only model that accepts `thinking: {"type": "between_tools"}`, the setting that turns off its up-front thinking. Any other model, Claude Sonnet 5.6 included, makes the Claude API return a 400 `invalid_request_error` whose message opens with:

```text
"thinking.type.between_tools" is not supported for this model.
```

When you change the model, change the request too. Either leave out the `thinking` field (spelled `Thinking` in the C# and Go SDKs) or send a thinking value that the new model accepts. If your destination is a model whose thinking is always on and you want as little thinking as possible, set effort to `low`.